An interviewer who raises criminal history during an immigration intake should tell the client why the question is being asked. That guidance is an example of a note on sensitive handling, meaning advice on how to approach a delicate topic. Notes of this kind accompany an ordered list of questions in every practice-area intake template of Anthropic's Claude for Law School Clinics plugin, so the template shows both what to ask and in which sequence.